**Attaching a repository from a different GitHub owner to a cloud session**

Cross-owner repository attachment came to Claude Code cloud sessions in version 2.1.282, released September 24, 2026. A running cloud session that already had one repository could have another attached even when it belonged to a different GitHub owner, for example the upstream of a fork. Sessions started from Slack were included.